Six best practices for waterfall charts, which bridge a starting value to an ending value through drivers, appear in the variance-analysis skill of Anthropic's finance plugin (knowledge-work-plugins repository). Drivers run from largest positive to largest negative, or in logical business sequence. The chart keeps to 5-8 drivers maximum, with smaller items aggregated into "Other". Start plus drivers must be verified to equal the end. Visual charts use green for favorable and red for unfavorable. Each bar is labeled with its amount and a brief description, and a "Total Variance" summary bar is included.